**Q: I like to tidy up meeting notes by hand afterwards. If I have Minutes Conversation Memory run its AI step again on a file I've edited, am I going to lose my changes?**

A: The re-run feature is built to keep them. Minutes Conversation Memory, a plugin in the Claude marketplace, can re-run its AI pass on meetings and memos that you have edited, and its listing names three safeguards:

- **Preview-first output:** the new result is shown as a preview first.
- **Backup-on-apply writes:** a backup is made when the result is applied.
- **Edit-preserving merges:** your edits are preserved when the new output is merged in.

The feature covers voice memos as well as meetings.